**Reconstructing what happened to an attestation**

Someone tracing an attestation's history on the Security posture page in claude.ai can find evidence that it was cleared, but not that a member's save was turned down beforehand because of a hidden or unloaded comment. Nor does the evidence of the clear show whether a comment was lost with it. Both gaps come from how the Activity Feed works: it skips these refused saves and logs clears without noting comment deletion.